**From what I understand, the Small Business plugin puts a connected Gmail inbox through the same ownership check as a Drive. Is that correct?**

Correct. The tenant-scope rules in Anthropic's Small Business plugin, which say that a connected document store is not the owner's by default, count a mailbox as a document store for this purpose. A connected Gmail or Microsoft 365 account is treated as the owner's only once one of two conditions is met. Either its address matches the business context, which is the `## Business context` block holding the business name and website domain, or the owner names the mailbox.